**I expected to see everything a subagent says in my `claude -p` stream, but I only get tool calls. Is something broken?**

That is the default behavior of Claude Code's `stream-json` output. For a forked skill (a skill that runs in a subagent), or a foreground subagent other than a fork, the first message is a `user` message containing the subagent's prompt or the skill's content. After it, Claude Code by default emits the run's `tool_use` and `tool_result` blocks.

The run's text and thinking blocks are included only if you pass `--forward-subagent-text` or set `CLAUDE_CODE_FORWARD_SUBAGENT_TEXT`. Version matters too: when Claude starts a forked skill with the Skill tool from the main conversation, its tool blocks need v2.1.86 or later, and its first `user` message needs v2.1.265 or later.